Choosing what happens after a demand-letter intake is left to the lawyer, and Claude's part is to lay out the options as a decision tree. Five branches serve as defaults (draft the X, escalate, get more facts, watch and wait, something else), but they are not fixed, and Claude is instructed to adapt them to the intake it has just produced. The tree follows the `## Outputs` section of the litigation-legal plugin's CLAUDE.md. This closing step is specified by `demand-intake`, a skill in Anthropic's claude-for-legal GitHub repository, which puts it this way: "The tree is the output; the lawyer picks."